Moviegoers ask a cinema chain's Claude chatbot how much is left on their gift cards. The developer has been exporting balances nightly into the searchable index that holds the help articles, so the figures are wrong after any popcorn purchase.

That index is embedding-based Retrieval Augmented Generation (RAG), which is not sufficient for real-time information such as account balances or policy details. Tool use fits instead: it brings live data into Claude's responses, and it also suits looking up customer information, retrieving order details and canceling orders for the customer. The definition below, passed as `tools=TOOLS` in the Python SDK's `messages.create`, performs no lookup. It lets Claude signal the application, which runs the query.

```python
TOOLS = [
    {
        "name": "get_card_balance",
        "description": "Look up the current balance of a gift card.",
        "input_schema": {
            "type": "object",
            "properties": {
                "card_number": {"type": "string", "description": "The gift card number."},
            },
            "required": ["card_number"],
        },
    }
]
```